**Two overlapping requests on the same Claude Messages API Thread**

Timing matters when requests continue a Thread in the Claude Messages API. If one request is still running from a given `previous_message_id` and a second request names that same value, the second one gets an HTTP 400 error. There are two ways out. One is patience: let the running request finish, then use the `id` of its response as the point to continue from. The other is to send the whole conversation again with `thread: {"type": "create"}`. The error code that identifies this overlap is `thread_continue_in_flight`.